**Q: The EFS workspace is created and I still haven't found where our own encryption key goes. We have a Legacy ZDR arrangement. Did I miss it in the creation form?**

You didn't miss it; the key comes after the workspace. For an organization with a Legacy Zero Data Retention (ZDR) arrangement setting up Enterprise Frontier Safeguards (EFS, in beta) on Claude Platform on AWS, you create and register the key, then attach it on the workspace's Data retention page in the Claude Console: https://platform.claude.com/data-controls/retention. This customer-managed key is optional. Attaching it can't be undone, can permanently turn on Access Transparency, and turns off some features. Once it's attached, or if you skip it, move on to checking your setup.